The Notion connector for Claude has a key feature that its marketplace listing calls "Turn chats into docs." The listing says that research, plans, specs and notes from a chat can be saved as Notion pages. Those pages are ones the team can review and edit, so the material produced in conversation is kept in the team's Notion workspace as a document.